The Claude SDK tool runner (beta) calls a tool function as soon as Claude requests it, and that automatic execution is a security consideration. Tools with side effects, such as sending emails, modifying databases or making financial transactions, need their inputs validated and their destructive operations gated behind human approval. The manual loop is the recommended place for such a gate, applied inline before the function is called.